Holding the Claude Enterprise plan still leaves a case in which members cannot reach private Model Context Protocol (MCP) servers from claude.ai through a tunnel: the organization's compliance setup may exclude the feature. Some compliance configurations make MCP tunnels in claude.ai unavailable, so check yours when planning a deployment. One named example of a setup that rules tunnels out is the HIPAA configuration.